**The scheduled tasks permission in Enterprise custom roles**

The scheduled tasks permission sits under **Remote sessions** and applies in Enterprise organizations that manage member access with custom roles. At least one of your roles has to include it for you to use `/schedule`, the Claude Code CLI command for cloud scheduled tasks (research preview). When none of your roles has the permission, the command is unavailable. An Owner can resolve this by adding the permission to one of the roles you hold.